A legal director at an online education company is tired of product managers pitching AI features without knowing what is already ruled out. She has no registry of allowed AI uses to point them to. Part 3 of the cold-start interview in Anthropic's ai-governance-legal plugin (claude-for-legal repository) helps in two ways.

It asks a governance tier question: whether approval is tiered, with some things the team can approve, some going to legal and some needing the board, or whether it is case by case.

Then, if she didn't upload a use-case registry, Claude offers at the end of Part 3 to write a standalone use-case registry and red-lines doc that she can share and maintain. It holds the same content just captured (approved, conditional, never), formatted so product teams and PMs can check before they propose something.